Whether a survey already exists decides which part of Jotform's Survey Builder plugin for Claude applies. Changing the questions, order or design of a survey that is already there is the job of `edit-survey`. Starting from only an idea and producing a new styled survey is the job of `create-survey`.